`defer_loading: true` is a setting that marks a tool definition on Claude Platform so that it is not loaded into the context window upfront:

```
defer_loading: true
```

It works together with a tool search tool, which the developer also adds so that Claude can discover the marked tools on demand. With both in place, a definition stays out of context until Claude asks for it. A set as large as 50 tool schemas therefore need not be loaded at the start, at the cost of one extra turn to look up a tool.